Rust 1.94.1 is the minimum Rust version for the Anthropic Rust SDK, the beta library for calling the Claude API from Rust applications. Any later version also meets the requirement. That minimum is separate from the version that Anthropic's Rust code samples target: the samples in the SDK's documentation are written for the latest stable version of Rust.